When a call to Claude Models on Google Cloud (Anthropic managed) succeeds, the ID for that request comes back among the response headers. A developer who wants it after calling Anthropic's Claude API through a Google Cloud project should read the header named `request-id`, which is present on successful responses.